When an integration needs to report who participated in a Zoom webinar, the path sits under `/report/webinars/` rather than `/report/meetings/`. The REST API Reports reference in the partner-built Zoom plugin (anthropics/knowledge-work-plugins on GitHub) shows the full call, with the webinar's ID filling the placeholder:

```bash
GET /report/webinars/{webinarId}/participants
```

In the plugin's reference, this endpoint goes by the name Webinar Participants Report.